Samples, jobs, markers and results are the four things named in a set of ten tools available in Claude for predicting spatial proteomics from H&E slides. The sample tools are `upload_sample`, `list_samples`, `get_sample`, `update_sample` and `segment_sample`. For jobs there are `submit_job`, `get_job` and `cancel_job`, and the remaining two are `list_markers` and `download_results`. Together they make up the tool list of the Strand AI connector.